**Downstream aggregators and added security checks**

Downstream aggregators are services, such as MCP server marketplaces, that consume metadata from the MCP Registry, the official metadata repository for public Model Context Protocol (MCP) servers, currently in preview. These aggregators and marketplaces can implement additional security checks, ratings or curation for the servers they list. Alongside the underlying package registries (npm, PyPI, Docker Hub and others), they are one of the two parties to which the MCP Registry delegates security scanning.